The `max_tokens` parameter of the Claude Messages API applies to each request separately. A tool loop with interleaved thinking (reasoning between tool calls) consists of several requests, so the parameter does not bound the loop as a whole. In the Python SDK, this argument to `client.messages.create` limits only the request that carries it:

```python
max_tokens=16000
```

To give Claude a target for the full turn, use a task budget.